A platform engineer's team already runs workloads on Modal. Asked to add an agent, he wants its tools to run there too, but he has no wish to write the logic that coordinates steps and recovers from failures.

Self-hosted sandboxes for Claude Managed Agents, which Anthropic announced in public beta at Code w/ Claude London 2026, divide the work this way. Tool execution moves to an environment the customer configures. That can be the customer's own infrastructure or a managed provider like Cloudflare, Daytona, Modal or Vercel. The agent loop, meaning the part that handles orchestration, context management and error recovery, stays on Anthropic's infrastructure. So the engineer sets up the place where tools run, on Modal or on his team's own servers, and Anthropic continues to run the loop.